**Q: Why does prefix_diff.py's exit status count a `CHAIN-BREAK` line? Isn't `!` just a heads-up?**

It is a real break, and the exit status includes it for that reason. The `!` chain line fires when turns you already sent to the Claude API come back with their thinking blocks changed in a way the API rejects, for example a block removed from the middle of the sequence or blocks reordered. Summarized messages that were left in place rather than removed also trigger it. This applies to preserved thinking, the check that binds each thinking block to its conversation on Claude Fable 5.1/5.2, Mythos 5.1/5.2, Opus 5.5+, Sonnet 5.5+ and Haiku 5.5.